**Q: Using `anthropic_beta_vault_credentials`. I assume the `client_secret_basic` and `client_secret_post` blocks expose the client secret fields, and only `none` is empty. Right?**

No. In the Anthropic Terraform provider's schema documentation for the `anthropic_beta_vault_credentials` data source, all three are listed without attributes. They sit under `items.auth.mcp_oauth.refresh.token_endpoint_auth`, part of the refresh token configuration of an MCP OAuth credential, and each has its own nested schema heading: `client_secret_basic`, `client_secret_post` and `none`. None of those headings is followed by any attribute. The documented refresh details are one level up, in `items.auth.mcp_oauth.refresh`: `client_id`, `resource`, `scope` and `token_endpoint` (Sensitive). The provider is in public beta, and breaking changes may occur.